**Two modes and one lifecycle: how the Zoom Video SDK UI Toolkit is organized**

The Zoom Video SDK UI Toolkit is a prebuilt video interface library for the web. The ui-toolkit skill of the partner-built Zoom plugin, kept in Anthropic's knowledge-work-plugins repository, explains that the toolkit wraps the Zoom Video SDK internally and that a session passes through the stages Join → Active → Leave/Close → Destroy.

The skill describes two ways of using the toolkit. Composite mode renders the full UI in one container. Components mode works with individual UI pieces instead.

Each piece has a method that displays it. `showControlsComponent()` displays the control bar, `showChatComponent()` the chat panel, `showUsersComponent()` the participants list, and `showSettingsComponent()` the settings panel. A single call to `hideAllComponents()` hides all of them. The show methods take a container, and the skill warns never to call components before `joinSession`:

```javascript
uitoolkit.showControlsComponent(container);
uitoolkit.showChatComponent(container);
uitoolkit.hideAllComponents();
```

The wrapped SDK remains reachable. Among the toolkit's five information methods, `getClient()` returns the underlying Video SDK client. The other four report on the session and the library: `getSessionInfo()` gets session details, `getCurrentUserInfo()` gets the current user, `getAllUser()` gets all participants, and `version()` gets version info.